Someone who wants Claude to build a tool, an app or a document meant for sharing needs an output that lasts and is shareable from the beginning, so the request should be for an artifact. A quick chart or diagram that supports thinking during a conversation is a different kind of output, one that persists only when the user decides to keep it. That second kind is a custom visual, offered in beta on Claude web and desktop.